Two colleagues at a logistics company disagree about whether a recorded session is worth their time. One is still deciding whether to use Claude in the company's product at all; the other has had a feature running on it for a while and suspects the material will be too introductory.

Anthropic aims "Building Agents with Claude Opus 4.8: Live Demos with Letta and Browserbase" at both of them. Its description addresses people evaluating Claude for their product and people already building on it, and says the session delivers practical insights from two teams, Letta and Browserbase. The evaluator can watch the two live demos of Claude Opus 4.8 inside shipping products, while the builder can compare her own experience with what surprised those teams and what did not work for them at first.